**Manual extended thinking and forced tool calls on the Claude API**

Manual extended thinking, set with `thinking: {"type": "enabled"}`, rules out forced tool calls on every Claude model. In this mode, `tool_choice` (the parameter that controls whether Claude calls a tool) supports only `auto` and `none`. To get a tool used, choose `auto` and say in the prompt when to use the tool. This request fragment for Claude Sonnet 4.6 shows the supported combination:

```json
{
  "model": "claude-sonnet-4-6",
  "max_tokens": 16000,
  "thinking": { "type": "enabled", "budget_tokens": 10000 },
  "tool_choice": { "type": "auto" }
}
```